**A chat that spans 11:59 p.m. and 12:01 a.m.**

At 11:59 p.m. a request to Claude Sonnet 5.6 succeeds, and at 12:01 a.m. the next one can fail. The app inserts today's date into `system` on each call, so the new day altered the content ahead of Claude's earlier thinking blocks and made them invalid under the prefix check, which models with preserved thinking run. A mode setting written into `system` would cause the same problem when it switched. Keep the system prompt as it was and state the new value in the newest turn.